**Including content when listing memories**

A page of memories returned with their `content` included holds no more than 20 items; that is the effect of the value "full". The alternative, "basic", is the default and leaves `content` as `null`. In the Anthropic Terraform provider, this setting is the `view` field, which sits beside the optional `path_prefix` and `depth` fields inside the `find_one_by` nested attribute of the `anthropic_beta_memory` data source.

```hcl
find_one_by = {
  view = "full"
}
```